A team building a travel-itinerary planner runs a side-by-side test of four Claude models on the Claude API. The test script changes only the model name between runs, and the developer assumes that every other setting is therefore equal.

One setting is not equal. The effort parameter steers how much a model with adaptive thinking thinks, and its default depends on the model:

| Model | Default effort on the Claude API |
| :-- | :-- |
| Claude Fable 5.2 | `high` |
| Claude Opus 5.6 | `medium` |
| Claude Sonnet 5.6 | `medium` |
| Claude Haiku 5.5 | `medium` |

Left unset, effort is `high` for Claude Fable 5.2 and `medium` for the other three. Thinking effort is one of the factors behind actual latency, so the difference can affect the timing results. To compare at the same named level, the developer sets effort explicitly in every run.